Graham manages e-commerce for a wine merchant and insists that nothing reaches the live StoreConnect shop until a person has said yes. A change is staged and waiting, and he asks how it can go out with Claude's help while that rule holds.

The StoreConnect Agent Skills plugin offers a command built around that order of events:

```
/sc-publish
```

It publishes one staged change in four steps: review, explicit human approval, submit, then verify live. Approval sits before submission, which is where Graham needs it, and the last step checks the result on the live store. The command handles a single staged change. When Graham's team needs deployment planning or cache rules, the `/sc-publish` description tells them to load the `storeconnect-sync-deploy` skill.